To reduce how often users must approve sandboxed shell commands in Claude Desktop Code sessions, an administrator has a policy option that carries a risk: the network and filesystem sandbox that Claude Desktop provides, along with other policy values it supplies, can be replaced by Claude Code's own managed settings. Studying that interaction comes before any deployment. The change itself is to set `sandbox.autoAllowBashIfSandboxed`, off by default, to `true` in Claude Code managed settings, after which most sandboxed commands, though not all, stop asking.